One Python codebase at a car-rental company serves two jobs. A counter screen streams quick answers from Claude while a customer stands waiting, and a back-office task streams a long fleet summary. Nobody ever decided how long either should wait before giving up.

Setting timeouts appropriate to the application is a best practice for code that streams from the Claude API. What counts as appropriate depends on the use: the counter screen can tolerate far less waiting than the summary, so the team should pick each limit deliberately.

Streaming code should also expect that an interrupted stream may leave incomplete content, so both jobs need a plan for partial text. A related point concerns the Python SDK's non-streaming calls: a large `max_tokens` raises `ValueError` when the SDK estimates more than about 10 minutes, unless the request streams or `timeout` is explicitly overridden.